**Naming approvers when one policy spans several GitHub hosts**

On one GitHub host, a Claude Approvals policy file names people and teams plainly, such as `acme/security`. Sharing the file between github.com and another host changes that: every login and team gets a separate entry for each host, and each entry begins with its host. A security team present on both would appear as `[github:acme/security, acme.ghe.com:corp/security]`. Bots follow a host-first order like `github:bot:renovate`, apart from `bot:claude` and `bot:github-actions`. The prefix is `github:` for github.com and the hostname for any other host.